A help-desk technician receives a vague ticket: "Claude can't get my Zoom meeting anymore." No error code is attached, and she needs a place to begin.

The partner-built Zoom plugin's MCP error reference (anthropics/knowledge-work-plugins, `zoom-mcp` skill) ends with a four-step debugging checklist:

1. Confirm the client can discover the current MCP tool list through `tools/list`.
2. Confirm the bearer token is fresh.
3. Verify the exact MCP-specific scopes, not just adjacent REST scopes.
4. Re-discover the target meeting or recording instead of reusing guessed IDs.

Scopes are the named permissions on the token; in testing, `search_meetings` asked for `meeting:read:search`. The first three steps line up with documented errors: wrong tool names give `-32602`, while expired tokens or missing scopes give `-32001` `Invalid access token`. She works through all four with the user.